`focus-events` and `allow-passthrough` are the two tmux options that must be `on` for a Claude Code mod's `Image` element (a PNG or raw pixels) to draw as a picture inside tmux. When tmux runs inside kitty or Ghostty, `allow-passthrough` can also be set to `all`. If either option isn't set as required, the user sees the element's dimmed `alt` text. Drawing inside tmux also needs Claude Code v2.1.310 or later and tmux 3.3 or later.